# Briefing before the first run: what model-written commands can reach

Before launching Anthropic's orchestration mode example for the Claude API (Python SDK, model `claude-opus-5-6`), sort its shell behavior into what is guarded and what is not. The example spreads work across parallel subagents, and each subagent gets the Anthropic-defined bash tool, declared as `{"type": "bash_20250124", "name": "bash"}`. The commands run in the application's code on your machine.

## Guarded

**API credentials.** The `run_bash` function strips two variables from the command's environment and avoids the startup file that might restore them:

```python
without_keys = ["env", "-u", "ANTHROPIC_API_KEY", "-u", "ANTHROPIC_AUTH_TOKEN"]
proc = subprocess.run(
    [*without_keys, "bash", "--norc", "-c", command],
    cwd=WORK_DIR,
    capture_output=True,
    text=True,
    errors="replace",
    timeout=BASH_TIMEOUT_SECONDS,
)
```

The `--norc` flag matters because `~/.bashrc` could export the keys again.

**Run time.** `BASH_TIMEOUT_SECONDS` limits a command to 60 seconds.

**Context size.** Stdout and stderr are combined and cut at `TOOL_RESULT_MAX_CHARS`, which is 8000 characters, so a noisy command cannot fill the context window.

## Not guarded

**Permissions.** There is no sandbox. A command can do whatever the process that started the example can do. Removing two environment variables does not change that, and the handler is example code only.

**Your files.** `WORK_DIR` is `os.getcwd()`, the directory you launched from. Starting the script inside a project is how you aim it at that project, so the commands operate on the real files there.

## The test exception

With the `DOC_TEST_MODE` environment variable set, bash works in a small throwaway fixture directory that is deleted on exit. That setting serves the automated docs harness and also caps the loops to a single turn, so leave it unset for your own runs.